**Do Managed Agents security settings restrict what my service key can do?**

*Our agent holds a key for our order system and talks to an MCP server we run. After years with other platforms, I want to know where the platform's responsibility ends.*

The security settings in Claude Managed Agents (beta) do not limit a key's permissions. You have to narrow those at the service that issued the key, which in your case is the order system.

Three other things also fall outside what the settings secure:

- Your custom tools.
- Your MCP servers.
- Your self-hosted infrastructure.

Hardening the Managed Agents deployment therefore leaves your MCP server's security to you, and it leaves the order key's permissions as broad as they were when issued.